An engineer at a biotech tools company wants the lab-software channel to begin using the team's self-hosted runner pool. The developer who manages Claude's Slack configuration has locked manual edits and assumes a ticket to lift the lock is needed.

No ticket is required for that move. Claude Tag read-only mode refuses manual changes to the environment setting, `environment_id`, except when the change starts or stops the use of a self-hosted runner pool. The engineer's switch onto the pool is accepted, and switching off it later would be too. Every other manual edit of `environment_id` in claude.ai or Slack is refused, even for an organization owner. Because the later change wins, an accepted edit can replace an environment set through the Claude Tag API. That API is in beta and available to Claude Enterprise organizations only.